`max_uses` is the Messages API setting on Claude's web search tool that caps how many searches happen in a turn. It is the way to enforce a limit. A system prompt plays a different role: it can steer a model such as `claude-opus-5-6` toward searching more readily or toward answering directly, but that is guidance on triggering. This Python tool entry allows at most five searches:

```python
tools=[{"type": "web_search_20250305", "name": "web_search", "max_uses": 5}]
```